The lead agent in a drone flight-planning tool collects findings from parallel Claude workers and passes them to users unchecked, so one worker's mistaken claim about an altitude calculation lands in the summary. The developer wants a second opinion on every result without building a separate reviewer service.

Anthropic's orchestration mode example for the Claude API (Python SDK, `claude-opus-5-6`) builds this into its fan-out, the step that runs subtasks as parallel subagents. Once the first wave completes, a second wave of verifier agents starts. The verifiers go through the same subagent code path, `run_subagent(model, prompt)`, with a prompt telling them to try to refute one result. The orchestrator, meaning the main agent loop, then receives every original result paired with its verdict and can weigh both. Fan-out multiplies token usage, so the mode is best reserved for work that justifies the cost.